**Ruby SDK, Managed Agents: what does the `file:` argument of the upload call take?**

Give it a `Pathname` that points at the local file. Load Ruby's `pathname` library first, then call `client.beta.files.upload`:

```ruby
require "anthropic"
require "pathname"

client = Anthropic::Client.new

file = client.beta.files.upload(file: Pathname("data.csv"))
puts "File ID: #{file.id}"
```

Hold on to `file.id`. In Claude Managed Agents, uploading a file and attaching it to a session are separate steps, and the ID links them. You pass it as `file_id` in the `resources` array when creating a session, or to `client.beta.sessions.resources.add` for a session that is already open. Note that the upload method sits under the SDK's `client.beta` namespace, like the rest of the Managed Agents calls.